# Confident verdicts compared with supported ones

The ad-manager skill in Anthropic's Small Business plugin has a gotchas reference file that pairs bad and good readings of ad data. Three of its warnings deal with conclusions the data cannot support. All figures below are the file's samples.

**One ROI number versus two counts.** Owners ask for the exact return on investment (ROI) of every campaign. The skill holds that no such number exists, because the ad platform and the owner's CRM (the customer record system) measure different things and always disagree. It calls a lone figure such as "Paid social ROI: 4.2x" fiction, and notes that owners take these numbers to lenders and partners. The better report for a campaign that spent USD 1,840 sets the platform's 34 conversions beside the CRM's 19 leads, 6 closed jobs and USD 9,400 in revenue, a 5.1x return. The platform's count would look better because it includes people who saw the ad and called later without clicking. The advice is to steer by the CRM number, which is conservative and tied to money actually collected.

**Cheap clicks versus no verdict.** Some campaigns run with no conversion event, so nothing records a result. Calling a Brand Awareness campaign with 2,400 clicks at USD 0.17 the best performer is a confident verdict about nothing, and budget moves off it. The better reading gives no verdict, observes that the cheapest clicks usually mean the cheapest attention, and recommends adding a conversion event and then allowing 30 days.

**A short run versus a trend.** Small accounts swing hard from week to week, so the skill warns against reading two weeks as a trend. It claims that half of all "the ads stopped working" panics are normal variance, and that reacting to them destroys the platform's learning and makes results worse.